**From generic labels to icons and one-click links in MCP clients**

Picture a slash command interface that lists tools from several Model Context Protocol (MCP) servers. When implementations exposed nothing but namespaced metadata, the client could only display generic labels, and users had no visual cue about each tool's origin. An icon shows at a glance which tool or resource source is active, and a documentation link puts further information one click away. Those two improvements, carried by the optional fields `icons` and `websiteUrl`, were the purpose of the proposal SEP-973, created 2025-07-15.